# Field notes: an infinite-scroll feed and an empty console

These notes come from an afternoon spent testing a news feed with Claude Sonnet 5.5 and the browser use tool (`browser_toolset_20260801`) on the Claude API.

**Setup.** I started by reading the example driver in `anthropics/claude-quickstarts`, under `browser-toolset`. It is a minimal Python and TypeScript driver for the SDK's browser toolset (in beta), and it steers Chromium over the Chrome DevTools Protocol. The example isn't production code, so I used it to learn the shape and wrote my own executor.

**Observation 1: references went stale.** The feed re-renders on scroll. A click on an element reference, the handle Claude uses to point at a page element, found nothing, and my executor answered:

```json
{
  "type": "tool_result",
  "tool_use_id": "toolu_01D7FLrfh4GYq7yT1ULFeyMV",
  "toolset_name": "browser",
  "is_error": true,
  "content": "Error: ref_3 is stale or not found on the current page. Re-read the page to get fresh references."
}
```

This matches a known limit of the tool. References are best-effort, and highly dynamic pages might not expose stable ones. Pages that re-render on scroll are one case; virtualized lists and canvas-rendered interfaces are others. The fallback on such pages is screenshots and coordinate clicks, so those members have to work well in my executor.

**Observation 2: a startup error was missing.** The feed logs an error while loading, yet `read_console` returned nothing about it. My automation had attached to the tab after the load. Both `read_console` and `read_network` start from the moment of attachment, and they can report only what the automation captures. Attaching first and then navigating to the feed puts the load inside the captured window.